**Q: Claude Code tells me artifacts need a claude.ai login, and the same message mentions my `ANTHROPIC_API_KEY`. What does my API key have to do with it?**

The message is naming a credential that takes precedence, and that leaves the session without a claude.ai login it can use to publish or read artifacts. `ANTHROPIC_API_KEY` is one such credential. Other examples are an `apiKeyHelper` setting and a Claude Console key saved by a previous `/login`.

Order matters for the fix. First remove the named credential the way the error message says to. Then run `/login` in Claude Code and select **Claude account with subscription**.